**`IZoomVideoSDKVideoSender::sendVideoFrame` (Zoom Video SDK for Linux)**

`sendVideoFrame` is the method of `IZoomVideoSDKVideoSender`, the raw video sender in the Zoom Video SDK for Linux. The Zoom plugin's API reference in anthropics/knowledge-work-plugins shows two overloads, both returning `ZoomVideoSDKErrors`. The first accepts one `frameBuffer`. The second accepts the planes `yBuffer`, `uBuffer` and `vBuffer` separately. Both then take `width`, `height`, `frameLength` and `rotation`.

```cpp
class IZoomVideoSDKVideoSender {
public:
    virtual ZoomVideoSDKErrors sendVideoFrame(char* frameBuffer,
                                             int width, int height,
                                             int frameLength,
                                             int rotation) = 0;
    // Alternative with Y, U, V planes
    virtual ZoomVideoSDKErrors sendVideoFrame(char* yBuffer, char* uBuffer, char* vBuffer,
                                             int width, int height,
                                             int frameLength,
                                             int rotation) = 0;
};
```